**Shortest Go snippet that prints all my message batch IDs?**

*Using the Anthropic Go SDK. I have a client already and just want every ID on stdout.*

Use the auto-paging iterator, which fetches additional pages for you:

```go
iter := client.Messages.Batches.ListAutoPaging(context.TODO(), anthropic.MessageBatchListParams{
	Limit: anthropic.Int(20),
})
for iter.Next() {
	fmt.Println(iter.Current().ID)
}
if err := iter.Err(); err != nil {
	panic(err.Error())
}
```

`iter.Next()` advances to the following message batch and drives the loop, and `iter.Current()` returns the batch that the iterator is on, whose `ID` field you print. Keep the last three lines. The call to `ListAutoPaging` returns only the iterator, so `iter.Err()` after the loop is the place where you check for an error.